**Q: What does it actually look like when the learning-output-style plugin has Claude ask me for code?**

The README of Anthropic's learning-output-style plugin gives a made-up example. In it, Claude says it has set up the authentication middleware and calls the session timeout behavior a security vs. UX trade-off: should sessions auto-extend on activity, or have a hard timeout? It then points to a location, asking the user to implement the `handleSessionTimeout()` function in `auth/middleware.ts`. Claude lays out both sides. Auto-extending improves UX but may leave sessions open longer, while hard timeouts are more secure but might frustrate active users. The user answers by writing 5-10 lines that implement the preferred approach.